# Decision guide: responding to `[claude-code:unrecognized_model]` in Claude Code

Claude Code writes a line beginning `[claude-code:unrecognized_model]` when a request uses a model ID that its version doesn't recognize and that no `modelOverrides` entry maps to a known model. The request is sent anyway, with the ID unchanged. Before v2.1.233, no line was written. The `model` field in the line's JSON names the ID, and the right response depends on where that ID came from.

| The ID is | Do this |
| :- | :- |
| Deliberate, such as an LLM gateway alias | Add a `modelOverrides` entry to your settings file |
| A model newer than your Claude Code version | Run `claude update` |
| A typo | Correct it in the model setting or alias variable that holds it |
| A typo, with `query_source` starting with `agent:` | Correct it where the subagent's model is set |

For a deliberate ID, the key is an Anthropic model ID and the value is your ID. A family alias such as `opus` is not the right key.

```json
{
  "modelOverrides": {
    "claude-opus-4-6": "my-proxy-model"
  }
}
```

With this entry, Claude Code handles `my-proxy-model` as `claude-opus-4-6` and the line stops.

**IDs that produce no line.** Provider IDs that resolve to a recognized model are not reported: Amazon Bedrock `us.anthropic.claude-...` IDs, Google Cloud's Agent Platform IDs with an `@` version suffix, and Microsoft Foundry deployment names containing a Claude model ID. For an Amazon Bedrock application inference profile ARN, Claude Code checks the model behind it. An ARN that it can't resolve, such as a mistyped one, also yields no line, so silence does not confirm that an ARN is correct.